**The file was edited and nothing changed**

Oleg, who administers Windows PCs for an insurance broker, followed a guide for Claude Desktop on third-party (3P) and added a key to `C:\Program Files\ClaudeCode\managed-settings.json`. The JSON is valid, but the key has no effect. He later learns that a predecessor had also set the `Settings` registry value under `HKLM\SOFTWARE\Policies\ClaudeCode`.

That registry value explains the symptom. Both places hold Claude Code managed settings, the administrator policy for Claude Code. When a machine has the registry value as well as managed settings files, Claude Code by default ignores most keys in the files. On macOS, a configuration profile for Claude Code has the same effect on the files.

Oleg should put the key in the registry value, and a Mac administrator would put it in the profile. The exception is a guide that rules those locations out.